**My Go code loops on `users.Next()` to list Anthropic org members. A reviewer commented "you never check for failure." Where does the error come out?**

It comes from `users.Err()`, which you call once the loop has finished. The complete pattern for auto-paging Admin API members in the Go SDK has three parts: create the pager with `ListAutoPaging`, advance it with `Next()` and read each member with `Current()`, then check `Err()`.

```go
users := client.Beta.Organization.Users.ListAutoPaging(ctx, anthropic.BetaOrganizationUserListParams{Limit: anthropic.Int(10)})
for users.Next() {
	user := users.Current() // ...
}
if err := users.Err(); err != nil { /* handle */ }
```

Auto-paging means `Next()` pulls further pages as they are needed. Your reviewer is right that the final `if` belongs in the code. The Admin API accessor requires an SDK release from August 26, 2026 or later.